**I always shrink my screenshots to tiny thumbnails before sending them to Claude, figuring smaller is safer. Is that the right habit?**

It works against you. For best results, images uploaded to Claude should measure 1000x1000 pixels or more, and small or low-resolution images should be avoided where possible. Shrinking a screenshot to a thumbnail can take it below that recommended size. The ceiling leaves plenty of room, because an image uploaded to a Claude chat can be up to 8000x8000 pixels. Aim for at least 1000x1000, and scale an image down only if it exceeds the 8000x8000 maximum for chat uploads.